**Pending invites expire on a fixed schedule**

A pending invite is an invitation to join an organization on Claude Platform that hasn't been accepted yet. Invites are among the resources that the Admin API manages for Claude Console and Claude Enterprise organizations. Each one stays valid for 21 days and expires after that. The period can't be configured, so an organization has no way to make it longer or shorter. Deleting pending invites that are no longer needed is a recommended practice for Admin API users.